A school librarian's volunteer built a panel that lists overdue books inside the chat. With three titles it looks fine, but with forty the bottom rows are cut off.

The panel is an MCP app widget, rendered by the host in an iframe, and the fix is an option on the `App` class from `@modelcontextprotocol/ext-apps`. According to the messaging reference in Anthropic's `build-mcp-app` skill, the frame is fixed-height without `autoResize: true`, so tall renders get clipped. With the option set, the `App` wires a `ResizeObserver` that emits `ui/notifications/size-changed`, and the host iframe height tracks the rendered content.

```js
const app = new App(
  { name: "MyWidget", version: "1.0.0" },
  {},                       // capabilities
  { autoResize: true },     // options
);
```

The reference says to set it for any widget whose height depends on data, and a list of overdue books fits that description.